Searching contacts and getting a contact's details are the two actions spelled out in the names `contacts_search_contacts` and `contacts_get_contact_details`. Together they form the smallest of three tool groups, next to three meeting tools and three AI results tools. These contact tools appear on the Claude marketplace entry for Zocks, which links Claude to the client data financial advisors rely on.